**So I set a `/goal` in Claude Code and walk away. What happens if my credits run out, or some background job just hangs forever?**

Claude Code 2.1.234 addressed both cases. When a turn dies on an unrecoverable error, the goal clears itself and shows a notice instead of staying armed. The changelog's examples of such errors are revoked auth, an exhausted credit balance and a context overflow.

For the stuck job, once background tasks have kept a goal waiting for 30+ minutes, Claude Code has Claude check in on them rather than wait indefinitely. To opt out of those check-ins, set this environment variable:

```bash
CLAUDE_CODE_GOAL_CHECKIN_MINUTES=0
```